# Worked example: cold versus warm prompt cache on the Claude API

Suppose an adjuster tool sends a long underwriting manual as its system prompt, and you want to see how prompt caching, which stops the same prefix from being reprocessed, changes response time. The steps use the `anthropic` Python SDK and the method of the Claude Cookbook's latency optimization notebook.

First, mark what to cache. A breakpoint is the field `"cache_control": {"type": "ephemeral"}` on a content block, so `system` changes from a plain string to a list with one text block.

Second, create a cold case. Placing a never-before-sent tag at the very beginning of the system prompt yields a prefix the cache has not seen.

```python
def build(tag):
    text = f"({tag})\n\n{manual}"
    system = [{"type": "text", "text": text, "cache_control": {"type": "ephemeral"}}]
    return {"model": model, "max_tokens": 16_000, "system": system,
            "messages": [{"role": "user", "content": "Which section covers rental reimbursement?"}]}
```

The cold variant calls `build()` with a new tag each time, while the warm variant reuses a tag it has already sent.

Third, check the reply's `usage` object. Besides `input_tokens` and `output_tokens`, it reports tokens written to the cache as `cache_creation_input_tokens` and tokens read from it as `cache_read_input_tokens`. Read both with `or 0`, so an empty value is treated as zero.

Fourth, compare fairly. Each variant here is a function without arguments that returns a dict of numbers:

```python
def compare(variants, repeats=3):
    runs = {label: [] for label in variants}
    for _ in range(repeats):
        for label, run in variants.items():
            runs[label].append(run())
    return {
        label: {k: statistics.median(r[k] for r in got) for k in got[0]}
        for label, got in runs.items()
    }
```

Runs go cold, warm, cold, warm, cold, warm, so a shift in load touches both, and the median of each number is reported. Latency varies with service conditions, and a rerun may give different figures.